A possible write-off or adjustment is the reason a reconciliation difference that has stayed open for 90+ days is escalated to management. Before that point, at 61-90 days, the escalation is one level lower: a supervisor is notified and the investigation is documented. In the reconciliation skill of Anthropic's finance plugin, published in the knowledge-work-plugins GitHub repository, the 61-90 day group carries the status "Overdue" and the 90+ day group carries the status "Stale".